Lite mode of the `/claude-api hillclimb` eval report draws no artifacts: no inline images, iframes, PDF views or render toggles. It links each trace file (the saved conversation of the Claude app for one case and rep) and stops there. The analyzer, which reads transcripts to propose changes, and the user both open the attached files directly from their `ref` paths. For that reason every `ref` stays relative to the flow root, as in `v2/out/case_3.html`, whichever report is built.